`modernize-extract-rules <name>` is the Code Modernization plugin command in Claude Code that writes a legacy system's business rules as testable Given/When/Then cards. Each card carries `file:line` citations and is re-checked by a second agent. In `modernize-review <name>`, a person then confirms or corrects the rules that look wrong, and those answers reach the plan and the build. With the live pane on, `/modernize-review-pane` does the same review one card at a time.